**Ten marketplace validations a minute, counted twice**

A Claude Enterprise organization gets 10 plugin marketplace validation requests each minute in total, whether they check a repository or a `.zip` archive. For example, six archive checks leave four repository checks in that minute. Every validation call also uses up part of a second budget, the 300 per minute shared by `GET` requests in the Plugins API. Both limits govern Validate Plugin Marketplace Repository (`POST /v1/organizations/plugin_marketplaces/validate_repository`).